An owner might have both QuickBooks and Xero connected, and the same figure must never be added up across them. Claude's instructions in that case are to ask which system is the source of record, say which one in the forecast, and draw the opening balance, receivables and payables totals from it alone. The second system contributes only detail found nowhere else. Anthropic's cash-flow-snapshot skill, part of the small-business plugin, sums up this handling of two connected ledgers as "read both, total from one".